**Does Claude Opus 5.6 get warned before tool results are cleared?**

*My agent counts on the heads-up before old tool results vanish, and it uses that moment to save notes. Does that still happen after upgrading from Opus 5.5?*

No warning arrives on the newer model. Context editing is a beta feature that can clear old tool results from a conversation. Claude Opus 5.5 gets a warning before the clearing happens, while Claude Opus 5.6 doesn't.

An agent designed to save its findings when warned loses that cue, and the API doesn't have to return an error for the change to affect you. Before migrating, check that your agent on Claude Opus 5.6 saves the results it needs in time, for instance soon after each important tool result comes back.